Calling `anthropic.NewCacheControlEphemeralParam()` takes no arguments and yields a prompt caching setting with the default TTL (time to live) of 5 minutes. In the Claude Go SDK, its result is assigned to `CacheControl` on a system text block, which caches that system prompt on the Claude API. A full request looks like this:

```go
params := anthropic.MessageNewParams{
    Model:     "claude-opus-5-6",
    MaxTokens: 16000,
    System: []anthropic.TextBlockParam{{
        Text:         longSystemPrompt,
        CacheControl: anthropic.NewCacheControlEphemeralParam(),
    }},
    Messages: []anthropic.MessageParam{
        anthropic.NewUserMessage(anthropic.NewTextBlock("Where do I start?")),
    },
}
```